A conference moderator types a name into his app's side panel and wants it to appear in the label on his video. The developer has to get that text from the panel to the copy of the app that draws the overlay.

The Zoom plugin in Anthropic's knowledge-work-plugins repository shows how a Zoom App's two instances communicate in Zoom Apps SDK camera mode, the mode that overlays content on the user's camera feed. The sidebar instance sends a command with `zoomSdk.postMessage`, and the camera mode instance receives it through an `onMessage` listener. No `connect()` call is required.

```javascript
// Sidebar sends command to camera mode instance
zoomSdk.postMessage({ command: 'show-nametag', name: 'John' });

// Camera mode instance listens (no connect() required)
zoomSdk.addEventListener('onMessage', (event) => {
  if (event.command === 'show-nametag') {
    document.getElementById('name').textContent = event.name;
  }
});
```

The plugin's quick start lists both `postMessage` and `onMessage` among the capabilities passed to `zoomSdk.config()`.